**Delivering prompts as written when the app adds its own text**

Some Python Agent SDK apps send prompts that include material the end user never typed. Two ways exist to mark such messages. For selected turns, add `"client_composed": True` to the individual streamed messages. For the whole session, use `ClaudeAgentOptions(verbatim_prompts=True)`, which is off by default and makes the SDK flag every user message that way so each prompt is delivered as written. The two don't mix, because the session-wide option overwrites whatever `client_composed` value a message carries. `verbatim_prompts` needs SDK 0.2.158 or later plus Claude Code v2.1.248 or later, which those SDK versions' bundled CLI already satisfies.